**Claude plugins for a product you use**

A Claude plugin for a particular product, when one exists, bundles that product's MCP connector with the skills that use it. The connector gives Claude access to the product, and the skills are written instructions for tasks. Adding the plugin is followed by one more step: you sign in to its connector, and you do that from the plugin's page.